ZDR, or zero data retention, is affected by customer-managed encryption keys (CMEK) on Claude Platform through a limit on where a key can be attached. Only two kinds of workspace accept one: a workspace with **Standard data retention**, which is 30 days, and a workspace that uses Enterprise Frontier Safeguards (beta). A workspace that fits neither description can't have a key attached.